To keep uploads small, a developer building a bot for a school timetable program shrinks its virtual display to a very low resolution. Clicks now go wrong throughout the session. They are not shifted in one fixed direction, and the misses are not limited to tiny targets. Accuracy is simply poor everywhere.

The bot relies on Claude's computer use tool, where Claude looks at screenshots returned by the application and requests mouse and keyboard actions. When click accuracy is consistently poor, the likely cause is a resolution that is too low.

The recommended first step is to try 1280x720 as a baseline and rerun the same tasks. That size is also one of the two resolutions suggested for general desktop work, alongside 1024x768. For web applications the suggestions are 1280x800 or 1366x768, and resolutions above 1920x1080 are best avoided to prevent performance issues.